In a code review for a genealogy research chatbot, a Python function checks for two known "bad" values on a user profile and lets everyone else through. The reviewer flags the default branch.

On Claude Platform, a user profile's `enforcement_status` summarizes its open enforcement actions, meaning restrictions and bans by Anthropic. It is `banned` while a ban is open, `restricted` while any other action is open, and `unrestricted` when none is. Any other value should be treated as `restricted`, so the default has to be flipped:

```python
def effective_status(enforcement_status):
    if enforcement_status in ("banned", "unrestricted"):
        return enforcement_status
    return "restricted"
```

A profile with both a ban and a restriction open reads `banned`. Responses leave the field out when the request's `anthropic-beta` header has `user-profiles-2026-09-04` or an earlier user profiles beta, and removing that beta brings it back.